**Three situations where a thread's tool calls should not run**

An agent on a Claude API message thread (beta, server-held conversation) should neither execute a response's tool calls nor continue the thread when the output may break its schema. This holds even when the response was stored. One trigger is a stream that drops while a strict tool or a JSON output format is in use. The other two come from rare schema mismatches on models later than Claude 5.5: an `error` event, when part of a strict tool call has already streamed, or a response that stops with `schema_enforcement_failed`.